Planning staff time for Claude use inside a vendor's product means assigning two jobs in-house. Someone at the customer company sets up a bucket and key that the company itself holds, with help from the vendor, and the company's team looks at each Safety Case. The company also can't count on Enterprise Data Controls, which leaves out requests that go through a vendor. This division of work applies to Enterprise Frontier Safeguards (EFS), Anthropic's beta offering, when it's obtained through a vendor.